**`access: "read_only"` on a self-hosted memory store**

`access: "read_only"` marks an attached memory store as not writable for a session in a Claude Managed Agents (beta) self-hosted sandbox. The `write` and `edit` tools refuse changes under the store's directory, and the worker uploads nothing from it. The memory-store endpoints add a further check by rejecting writes made with the session's `secret`, its per-session credential. The `write`/`edit` refusals arrive as tool errors and are the only memory errors the agent sees.